**The Claude Models API just lists what models exist, doesn't it? I never saw it as useful for anything else.**

That view went out of date on March 18, 2026, when Anthropic added model capability fields to the Models API. Both of these endpoints began returning them:

```
GET /v1/models
GET /v1/models/{model_id}
```

The new fields were `max_input_tokens`, `max_tokens`, and `capabilities`, the last of which is an object. With them, an application could query the API to discover what each model supports. The same three fields came back whether you fetched the full list or looked up a single model by its ID.